Viktor supports a team of translators who kept projects locally on their laptops. He wants to see whose local projects have ended up in their Claude accounts, and so far he has been asking each person.

The Claude Compliance API marks these moves. On a `role_assignment_granted` activity from `GET /v1/compliance/activities`, the `basis` field gives the reason for an automatic grant. The value "desktop_project_move" identifies the owner of a local project that Claude Desktop moved to their Claude account as a private project.

```python
moves = [a for a in activities
         if a.get("basis") == "desktop_project_move"]
```

In this Python filter, `activities` is the list Viktor fetched, and `target_id` on each match identifies the grantee. The result is incomplete for earlier history: moves recorded before this value existed (November 2026) omit `basis`.